**Offering a report before it's finished**

At a survey company, Hiro's Claude connector starts a background job and immediately returns a link to the future report. The link expires after one minute, and the job keeps overwriting the same file as results arrive.

Downloads from a connector tool use the experimental MCP File Uploads and Downloads extension, which can have breaking changes. Anthropic's servers fetch the file from the URL in the tool's result, so Hiro's timing has to change in four ways:

* He lists a file in `downloads` only after it's ready to fetch.
* He doesn't change the file while its URL is valid.
* He keeps the URL valid for about an hour.
* He lets the URL serve more than one `GET`, if his storage can.

A frozen file also keeps matching its stated `size` and `digest`. A mismatch with either one fails the download.